A Zoom Chatbot API bot token is obtained without user interaction, as the Zoom Plugin's API Selection Guide shows. The app base64-encodes `CLIENT_ID:CLIENT_SECRET`, POSTs it to `https://zoom.us/oauth/token` in an `Authorization: Basic` header with the body `grant_type=client_credentials`, and uses the returned `access_token` as a Bearer token for bot messages.

```javascript
const credentials = Buffer.from(`${CLIENT_ID}:${CLIENT_SECRET}`).toString('base64');
const response = await fetch('https://zoom.us/oauth/token', {
  method: 'POST',
  headers: { 'Authorization': `Basic ${credentials}` },
  body: 'grant_type=client_credentials'
});

const { access_token } = await response.json();

fetch('https://api.zoom.us/v2/im/chat/messages', {
  headers: { 'Authorization': `Bearer ${access_token}` }
});
```